Sending thinking type `"enabled"` to a Claude model that lacks extended thinking gets the request rejected by the Claude API. The way forward is migration from `budget_tokens` to adaptive thinking, with `output_config.effort` as the control. The rejection arrives with status 400 and type `invalid_request_error`, and its message names both replacements:

```text
"thinking.type.enabled" is not supported for this model. Use "thinking.type.adaptive" and "output_config.effort" to control thinking behavior.
```